**Am I right that the baseline in Anthropic's "From Claude Code to an AI-native SDLC" webinar tracks quality as well as speed?**

You are. Among the things that the on-demand webinar teaches is how to take a baseline, meaning a set of starting measurements, that pairs every speed measure with a quality measure. The pairing applies to each one, so no speed figure in the baseline stands without a quality figure beside it. The session comes from Anthropic's Applied AI team and covers moving enterprise engineering organizations from first use of Claude Code to an AI-native software development lifecycle (SDLC).